**Q: I'm new to this. What is Claude Security, and does my organization need access to the underlying model to use it?**

Claude Security is the hosted form of scheduled codebase scanning, as described in Anthropic's AI-native SDLC playbook of August 21, 2026. An organization connects a GitHub repository, and the scans run on Claude Mythos 5 in Anthropic's infrastructure. Each finding is validated before it is reported and comes with a confidence rating. Suggested patches are reviewed and applied in Claude Code on the web.

Model access is not required. Because the scans run on Anthropic's side, the organization gets the findings without needing access to Claude Mythos 5 itself.